**Inheriting a family-tree script**

A new hire at a genealogy startup is handed a Python file that keeps calling Claude until it finishes tracing records, and is asked whether the team must keep maintaining it. Simplified, it is the standard hand-written Messages API agent loop:

```python
messages = [{"role": "user", "content": task}]
while True:
    response = client.messages.create(
        model="claude-opus-5-6",
        max_tokens=1024,
        messages=messages,
        tools=tools,
    )
    messages.append({"role": "assistant", "content": response.content})
    if response.stop_reason == "end_turn":
        break
    for block in response.content:
        if block.type == "tool_use":
            result = execute_tool(block.name, block.input)
            messages.append({
                "role": "user",
                "content": [
                    {"type": "tool_result", "tool_use_id": block.id, "content": result}
                ],
            })
```

Each pass saves the reply as an assistant message and exits on `end_turn`. Otherwise it runs every `tool_use` block and returns the output in a user message, linked to its request by `tool_use_id`.

Claude Managed Agents (beta) replaces most of this: sessions hold the history, built-in tools run in a sandbox, and `session.status_idle` marks the end. The client still runs custom tools.